**Matching a design need to async tools support**

A design built on async tools in the Claude Messages API, where calls may finish later in the conversation, often needs other features too. Adding or withdrawing a tool partway through is supported as mid-conversation tool changes. Continuing a conversation on a thread works within limits through message threads, and using fallback models likewise has limits under server-side fallback. One feature depends on the kind of organization: only Claude Enterprise organizations have access to inference hooks.